**How to check the sandbox in one Claude Desktop SSH session**

Use this procedure to see whether the sandbox from your Claude Desktop policy is running on a remote host, where Claude Code runs during an SSH session. It requires Claude Desktop 2.31226.0 or later and a policy that includes the sandbox.

1. Have the user open the session and wait for Claude to finish replying.
2. Have them enter `/status` in the message box.
3. Read the **Sandbox** row of the **Session info** card.
4. If there is no such row, have them send a message and enter `/status` again once Claude has replied.

Each value maps to a state or to a `reason`, the code that your collector receives:

- **On · Strict**: Claude Code reports your policy's sandbox turned on and running.
- **Off · can't start**: `cannot_start` or `unsupported`.
- **Off**: `overridden`, and Claude Code reports that no sandbox is running.
- **On · not fully applied**: `overridden`, and Claude Code reports a sandbox that Claude Desktop can't match to your policy.
- **Couldn't check**: `unknown`.

For either `overridden` value, look at the Claude Code managed settings on the host. They can replace your policy without mentioning the sandbox at all, or they can loosen it or turn it off. With `sshHostSandboxUnavailable` set to `refuse`, entries in `sandbox.excludedCommands` are a cause too. In Claude Desktop 20.24353.0 or later, host settings that turn the sandbox off produce no **Sandbox** row.

**Couldn't check** comes with no message in the session. Claude Code gave no answer that Claude Desktop can read, so test directly: in a session on that host, ask Claude to run the two commands documented under "Check that sandboxing works".